`stop_reason='max_tokens'` on an `advisor_result` or `advisor_redacted_result` block means that the advisor tool (`advisor_20260301`, in Claude Platform's beta Messages API) reached the `max_tokens` cap in its tool definition, which bounds thinking plus text per call. In that case a truncation note is also appended to the advice text seen by the worker model, the model that receives the advice. In redacted mode, the note is inside the encrypted blob.